Release engineer Colette's script sends a bot account's token to GitHub, but from a Claude Code session the requests don't act as the bot. She considers moving the token into the URL.

Her session uses Anthropic-managed git, the git access claude.ai sets up for a session, so the self-hosted Agent Proxy relays its GitHub traffic to Anthropic. The proxy removes `Authorization`, `Proxy-Authorization`, and any headers you strip, so a token that a tool sends to GitHub in `Authorization` isn't used. Anthropic makes the request as the session's GitHub identity.

Anthropic receives each relayed request with its cookies, the tokens in its query string, and its body, and also GitHub's response. A token placed in the query string or body therefore reaches Anthropic, and redaction doesn't apply to relayed GitHub traffic.